`https://zoom.us/oauth/token` is the token endpoint that the Zoom plugin's WebSockets runbook names for generating Zoom WebSockets access tokens. The Zoom plugin is a partner-built Claude plugin in the anthropics/knowledge-work-plugins GitHub repository. According to its runbook, the request uses S2S (server-to-server) credentials together with the account ID, and the token that comes back should be refreshed before it expires. Confirming this OAuth token generation is the first of the runbook's checks.